**Can I paste three paragraphs about what an agent does into its `name`? I want operators to understand it at a glance. (Claude Managed Agents)**

Three paragraphs probably won't fit there. On `agents.create()`, the human-readable `name` must be 1 to 256 characters, so it can be neither empty nor long. Explanatory text belongs in the optional `description` field, which allows up to 2048 characters. Instructions meant to shape how the agent acts go in a third place, the `system` prompt, which defines the agent's behavior and holds up to 100K characters. A workable split is a short label such as "Billing Support Agent" in `name`, your paragraphs in `description` as long as they stay within 2048 characters, and the operating instructions in `system`.